The item `shape-composition-megascenes` is included in the Image Generator plugin by MegaScenes, listed in the Claude plugin marketplace. It is meant for use when a person wants a modular geometric pattern tile. In that situation it tells Claude to assemble explicit shapes, repetitions, layout and palette with MegaScenes, and then to give the person the tile's file link.